Grapefruit, grapefruit juice, Seville oranges and red wine are items a trial may ask participants to avoid, beginning a to-be-specified number of days before the study intervention starts and lasting until after the final dose. Pomelos, exotic citrus fruits, grapefruit hybrids or fruit juices can optionally be added. This dietary restriction is customizable sample wording from Section 5.3 Lifestyle Considerations of the NIH-FDA Phase 2/3 clinical trial protocol template, which the clinical-trial-protocol skill in Anthropic's anthropics/healthcare GitHub repository contains.